Once a peer comparison is finished, five points are up for review: whether the statistics produced unexpected insights, whether gaps in the data limited the analysis, whether stakeholders requested metrics that had been left out, how the time taken compares with the time it should take, and what would make the work more useful next time. This after-the-fact review closes comps-analysis, the comparable company analysis skill in the market-researcher plugin of Anthropic's financial-services repository.